**"Where does the handbook say that?"**

Employees at a retail chain ask a Claude-powered help desk about holiday schedules and expense rules, and the answers come from the staff handbook. Store managers keep replying with the same question: which paragraph is this based on? The developer tried a string-matching script that guesses the relevant paragraph after each answer, and it often points at the wrong one.

Citations is the Claude Platform feature for this. With Citations, Claude's answers about your documents cite the exact passages that support each claim. The link is made claim by claim, so an answer that states a rule about overtime and another about travel can point to a passage for each. The help desk can present those cited handbook passages beside the answer and retire the matching script.